**Q: Claude rewrote a chunk of my Google Doc and I prefer the original. Is there a special revert button?**

Google's ordinary tools handle it, because every edit by Claude for Google Workspace is a normal edit in the file's history. That is true across the beta extension, in Google Docs, Sheets, and Slides.

Use Undo for the most recent change. To go further back, open File, Version history, See version history, and restore an earlier version.

In Google Docs, Claude's edits land as direct edits rather than suggestions. If you want to review each change before it is made, use "Ask before edits".